Addepar queries in the portfolio-rebalance-review skill (Anthropic's Claude for Financial Advisors plugin) should have lookthrough turned off for drift purposes. Lookthrough decomposes a fund into its underlying constituents, which the skill regards as a separate risk-review lens. An IPS (investment policy statement) names its allocation sleeves at the fund-commitment level, and lookthrough silently returns an incompatible set of buckets with no warning. The skill also says to group by `direct_owner` and not by `account`, because `account` is not a valid grouping key and produces an error.